Explicit human review and approval had to come before any code or content reached children: that was the safety requirement facing one team building an AI tutor. Its challenge was to turn out engaging lessons and interactive games quickly without giving up that check. The team was Super Teacher's, as described in Anthropic's case study of the Claude customer. Emphasizing the elementary-school tutoring company's commitment to quality and safety, its founder, Tim Novikoff, said, "No code goes into production without explicit human review and approval."